An engineer whose team writes only C# has inherited the bridge code that connects their app to a native video library. Before rewriting anything, he wants to know which parts are already sound.

The Zoom plugin's Windows Video SDK guide, in Anthropic's knowledge-work-plugins repository, reviews that bridge, the C++/CLI wrapper ZoomVideoSDK.Wrapper, and credits six things. It uses `gcroot<T^>`, which prevents garbage collection of the managed object it refers to. It follows the finalizer-plus-destructor pattern for proper C++/CLI cleanup. It uses `LockBits`, which gives direct access to bitmap memory, for converting YUV video frames; the guide calls this 100x faster than `SetPixel`. Its `SimpleNativeHandler` implements all 80+ delegate callbacks. Its error handling gives status messages for all operations. Finally, `StopVideoPreview` cleans up its handler. The guide rates the wrapper production ready with fixes.